**What's the permanent fix?**

*We keep hitting the "bound to a different conversation" 400 on the Claude API with Claude Opus 5.5. I'd like to fix the design properly. What should the integration look like?*

Make it append-only: add new content at the end of the conversation and leave earlier content as it was. The preserved-thinking prefix check rejects a thinking block when something before it has changed, so the work has three parts:

1. Identify the change. The error message can name it.
2. Stop making it, and deliver updates at the end of the conversation instead. Otherwise, new conversations can run into the same error.
3. For conversations already in progress, continue sending the `system` and `tools` from each one's last successful request.